A fallback login method matters for apps that use signing in with Claude (beta), because approval is impossible for some people. One example is a person whose memberships are all in Claude Enterprise organizations, at least one of which has verified the person's email domain. The app gets the same redirect error for this person as for someone who refused: `access_denied`. Its message should therefore state that the sign-in wasn't completed, avoid assuming a refusal, and point to the other method.